**Q: A colleague told me there's a lemlist integration I can add to Claude. Is that right, and where would I look for it?**

Your colleague is right. lemlist has a listing in the Claude marketplace on claude.com, at https://claude.com/marketplace/plugins/lemlist. The page carries the tagline "AI agents find signals, enrich leads, enable outreach" and offers an "Add to Claude" option, which opens in a new tab. Below the tagline, the listing gives a one-sentence description of the plugin, which covers managing lemlist campaigns, searching leads and analyzing performance, and then names the ten tools that the plugin includes.